**So lists are never allowed as answers in an MCP evaluation, right?**

Not quite never. The default in Anthropic's mcp-builder evaluation guide is that answers must not be complex structures: no list of values, no list of IDs or strings, no complex object, and no natural language text. An exception exists, but it has conditions. The answer has to be straightforwardly verifiable by direct string comparison (checking the response against the expected text), it must be realistically reproducible, and it should be unlikely that an LLM would return the same list in any other order or format. A list of repositories that could come back in any sequence fails that test, and the guide suggests asking for a count or a superlative instead.